**Q: I called the Claude Enterprise per-user cost endpoint and the same person shows up three times. Isn't it supposed to be one line per user?**

One row per user is only the default. The legacy Get Per-User Cost endpoint (`GET /v1/organizations/analytics/user_cost_report`) returns a `data` array ranked by the `order_by` metric in the `order` direction, and a user gets several rows when `group_by[]` or `bucket_width` splits that user's cost. Rows split out by `cost_type` or `token_type` stay adjacent and are ranked as one unit, so that breakdown isn't scattered through the ranking. Remove both parameters to get back to a single row each.

The endpoint needs a Claude Enterprise plan and an API key with the `read:analytics` scope. New integrations should use `GET /v1/organizations/analytics/cost` instead.